**Q: Never touched MongoDB. How do I get a cluster running for the Claude Cookbook's Claude and MongoDB RAG tutorial?**

The March 2024 tutorial uses MongoDB Atlas, and the steps are these:

1. Register for a free MongoDB Atlas account, or sign in if you have one.
2. Select "Database" in the left-hand pane, which opens the Database Deployment page.
3. Click "+Create" to make a new database cluster.
4. Once the cluster is deployed and appears on that page, click its "Connect" button to see the connection options for various language drivers.

Remember to whitelist the IP address of the host that runs your Python code. When creating a proof of concept, you can whitelist 0.0.0.0/0, which allows any IP.